A finished, winning proposal that cannot be uploaded is described as "the most avoidable loss in this work." It happens because getting registered on SAM.gov and several agency portals needs anywhere from days to weeks. The prevention is to confirm portal status as part of deciding whether to bid (the go/no-go), ahead of saying go, and to call a no-bid if registration cannot finish by the deadline, noting that it should start now for the next cycle. This guidance comes from grant-rfp-writer, a skill in Anthropic's small-business plugin.